Every night at 3 a.m., a job at a research lab uses an agent to scan experiment logs and summarize failures. Nobody is awake to click "approve", and Ingrid, who runs the job, wants anything that would require a human decision to be refused.

The Claude Agent SDK's `"dontAsk"` permission mode is made for headless agents like this one. It denies calls that would show a permission prompt. Most calls that match an allow rule still run, so Ingrid lists the tools the job needs, for example `["Read", "Glob", "Grep"]`, in `allowed_tools` and sets `permission_mode` to `"dontAsk"` in Python (`allowedTools` and `permissionMode` in TypeScript).

Two caveats apply. An allow rule covers most matching calls, not all of them. And a mod that she has installed can still approve some of the calls that the mode would otherwise deny.